A paused `assistant` turn in the Claude Messages API is one that ends in a server tool result. A mid-conversation `system` message (a `role: "system"` entry in `messages`, on select models) may directly follow it, but only with `text` blocks. The API does not accept `tool_addition` or `tool_removal` blocks in that spot. Those blocks implement mid-conversation tool changes, which are in beta. To alter the available tools, resume the paused turn and send the change in the next `system` message.